Priya is building a scheduling app for tutors and wants a "Connect to Zoom" button that sends each tutor off to approve access. The REST API authentication guide in the Zoom plugin (`partner-built/zoom-plugin` in Anthropic's knowledge-work-plugins repository) gives a complete Express.js example of Zoom User OAuth 2.0 built with `express`, `axios` and `crypto`. Its `/auth/zoom` route creates a random `state` string for CSRF protection, keeps it in the session, and redirects to Zoom's authorization URL with four query parameters:

```javascript
app.get('/auth/zoom', (req, res) => {
  const state = crypto.randomBytes(16).toString('hex');
  req.session.oauthState = state;

  const authUrl = new URL('https://zoom.us/oauth/authorize');
  authUrl.searchParams.set('response_type', 'code');
  authUrl.searchParams.set('client_id', ZOOM_CLIENT_ID);
  authUrl.searchParams.set('redirect_uri', REDIRECT_URI);
  authUrl.searchParams.set('state', state);

  res.redirect(authUrl.toString());
});
```

`ZOOM_CLIENT_ID` comes from `process.env`, and `REDIRECT_URI` must match the URI registered for the OAuth app.